One item remains on the setup checklist for a translation agency's project-tracking tool: "Decide which reference material the AI reads." The developer who owns it has bookmarked lessons, sample code and long guides about Claude, and cannot tell which were prepared with a model as the reader.

Claude Platform names two resources for AI ingestion, that is, for a model to take in as input. The first is the API primer for Claude ingestion, a concise API guide meant for Claude, at https://platform.claude.com/docs/en/claude_api_primer. The second is llms.txt, an LLM-optimized documentation index, at https://platform.claude.com/llms.txt. LLM stands for large language model.

The choice follows the need: the primer for a short guide to the API, llms.txt for an index of the documentation. Quickstarts, courses, the Claude Cookbook, use case guides and the glossary are grouped separately as learning resources.